An independent developer publishes a Model Context Protocol (MCP) server that reports when a monitored website goes down. Users write in from four different apps, and he wonders whether a single way of delivering alerts would reach all of them.

Alerts like these belong to the MCP Events extension (`io.modelcontextprotocol/events`), in which a client subscribes to upstream events and receives them by poll, push or webhook. The community-maintained MCP Extension Support Matrix shows that his four host applications split in two. OpenCode and Docker Agent support Events by push only, while Hermes Agent and OpenClaw support it by webhook only. No single mode covers all four, so reaching everyone takes both push and webhook. He also notes that most of these implementations predate SEP-3415 reaching Final and track the draft specification.